A consultancy sells a Java tool that drafts grant applications for nonprofits. Each customer already buys cloud services from somewhere, so the developer is preparing one build profile per cloud and has been guessing at dependency names.

The Anthropic Java SDK publishes a separate artifact for each platform, all under the `com.anthropic` group:

- Amazon Bedrock uses `anthropic-java-bedrock`.
- Claude Platform on AWS uses `anthropic-java-aws`, which is in beta.
- Claude Models on Google Cloud (Google managed) uses `anthropic-java-vertex`.
- Claude Models on Google Cloud (Anthropic managed) uses `anthropic-java-google-cloud`, also in beta.
- Microsoft Foundry uses `anthropic-java-foundry`.

AWS and Google Cloud each appear twice, so knowing the cloud vendor isn't enough; she needs to ask which offering the customer has. Each artifact provides `Backend` implementations, the platform-specific classes passed to the client. It is installed alongside `anthropic-java`, with the same version number on both.